A fitness community app used to check one member post per Claude API request, with `max_tokens=200`. The developer has rewritten the prompt to hold many posts at once but left that number alone, even though the reply must now list an ID, categories and an explanation for every flagged post.

Batch moderation might need a higher `max_tokens`, the parameter that limits output tokens, to accommodate longer responses. Anthropic's single-message example, `moderate_message_with_definitions`, uses 200, while its batch example uses 2048. In the Python SDK, with `assessment_prompt` holding the posts and unsafe categories:

```python
response = client.messages.create(
    model="claude-haiku-4-5-20251001",
    max_tokens=2048,  # Increased token limit to handle batches
    messages=[{"role": "user", "content": assessment_prompt}],
)
```

There is a ceiling on this value. The chosen model has a maximum number of tokens it can output, listed in the All models table, which is worth checking before raising the number further.